**Does Always allow on a Microsoft 365 connector tool only matter while I'm chatting, or does it affect things that run unattended too?**

It reaches further than live chats. When a Microsoft 365 connector tool is on Always allow, Claude may use it without asking anyone first. That includes "Automatically approve" mode and some scheduled tasks, for example a cloud scheduled task set to "Automatically approve" or a Claude Code routine. Tools on Always ask work out differently for unattended runs: a scheduled task in the cloud may wait for approval, or it may finish without using those tools. A cloud task that needs to send an email through a tool on Always ask could therefore end with nothing sent.